Matryoshka learning is the technique behind shortenable vectors in Voyage AI models that support multiple output dimensions, `voyage-code-4` among them. It places coarse-to-fine representations within a single embedding. Consequently, vectors already in storage can be cut down by keeping the leading subset of their dimensions, for example the first 256 of 1024. The truncation has a required second step: normalize the shortened vectors again.